**Lab exercise: watch state carry across Claude bash tool turns**

*Goal.* Observe what an application must preserve when it implements the bash tool (`bash_20250124`), where Claude requests commands and the application executes them.

*Setup.* Use a container or virtual machine with a Git repository and a few CSV files. Start one bash process, and feed it these commands in order, as though each arrived in its own `tool_use` block:

```bash
df -h && free -m
export PATH=$PATH:/new/path && echo $PATH
wc -l *.csv && ls -lh *.csv
tar -czf backup.tar.gz ./data
git status && git add . && git commit -m "message"
```

*Step 1.* Record what each line does. The first checks disk and memory, the second extends the search path, the third counts lines in the CSV files and lists them, the fourth archives `./data` as a backup, and the fifth commits the work.

*Step 2.* Run `echo $PATH` in the same process. `/new/path` is still present because the shell stayed alive.

*Step 3.* Start a fresh bash process and run `echo $PATH` again. The addition is gone. Bash session state lives on the client side, and only the application can maintain it between turns.

*Step 4.* Note when each output could reach Claude. Nothing is streamed: the results arrive only once the application places them in a `tool_result` block in the next request.

*Discussion.* In long-running agent workflows, Git can serve as a checkpoint-and-recovery mechanism. Describe what the commit from the fifth line would let an agent return to after a bad edit.